**Before I build a regex to clean up connector names for an adoption report: does the Claude Enterprise Analytics API return them exactly as each source labels them?**

It does not, so you can probably skip the regex for spelling variants. The Claude Enterprise Analytics API normalizes connector names across sources, which means different spellings of one connector come back under a single name. In the connector usage endpoint, these three labels all appear as `atlassian`:

- `Atlassian MCP server`
- `mcp-atlassian`
- `atlassian_MCP`

Key your report on the normalized value from the response. A join against a list that still holds the original label, such as `atlassian_MCP`, will find no match in the connector usage data, because that usage is reported as `atlassian`.